The moment a running tool call gets interrupted is the same however you stop a self-hosted Claude Managed Agents session (beta): the worker has to notice the request on its next lease heartbeat. What you control is when the work item's state changes. Waiting for the worker to cancel in-flight calls and confirm is the default, with the item passing through `stopping` to `stopped`. Marking it `stopped` immediately, without that confirmation, is what `force: true` does.